**Where `web_search` and `web_fetch` run**

`web_search` and `web_fetch` in Claude Managed Agents (beta header `managed-agents-2026-04-01`) execute on Anthropic's servers rather than inside the sandbox. The environment still affects them in one case: a cloud environment with `limited` networking applies its `allowed_hosts` list to both tools. Environments with `unrestricted` networking place no limit on them, and neither do self-hosted environments. The per-tool lists, `allowed_domains` and `blocked_domains`, narrow what the tools can reach further.